**Q: Am I right that "recognised" in the Binder Gauntlet back-test doesn't prove the predicted pose matches the crystal structure?**

Correct. In the Binder Gauntlet PD-L1 back-test, "recognised" means only that a confident interface was output by the screen, which runs ESMFold2 fast, ESMFold2 full and Protenix. The authors did not compare the predicted complexes of avelumab, BMS-936559 or DBL2_02 with their deposited structures, PDB 5GRJ, 5GGT and 7XAD. According to the back-tests page, a DockQ calculation would say whether the confident poses are the right ones, so that question was left open.